**How to keep a lasting reference to an RBAC Role in Terraform**

This example uses the Anthropic Terraform provider, which is public beta software. `terraform init` installs it from the Terraform Registry for any configuration that uses `source = "anthropics/anthropic"`, its only official source address.

**Step 1. Look the role up by ID.** The `anthropic_beta_rbac_role` data source reads a single RBAC Role and needs just one argument, the String `rbac_role_id`.

```hcl
variable "role_id" {
  type = string
}

data "anthropic_beta_rbac_role" "selected" {
  rbac_role_id = var.role_id
}
```

**Step 2. Pick the attributes you need.** The data source returns `id`, `display_name`, `source`, `created_at` and `updated_at`. All five are read-only, so a configuration can refer to them but does not set them.

**Step 3. Store the `id` and show the name.**

```hcl
output "role_reference" {
  value = data.anthropic_beta_rbac_role.selected.id
}

output "role_label" {
  value = data.anthropic_beta_rbac_role.selected.display_name
}
```

The first output is the value to keep. The second gives the role's name, which for a built-in role is Anthropic's name for the access granted by that role. Because Anthropic may change that name, a record keyed on `display_name` can stop matching, and a lasting reference belongs on `id`.